**How `ant apply` handles repeat runs in the road trip planner**

`ant apply` writes each resource into the lockfile `claude-lock.json` the moment that resource exists. In Anthropic's road trip planner quickstart, where `./agents/setup.sh` invokes it, this means a run that fails partway picks up where it stopped the next time. Once a run has completed fully, running setup again applies edits to the vault, the environment and both agents (the planner and the reviewer) from their files.

```bash
./agents/setup.sh
```